Results from Claude API list methods arrive in pages, which leaves a Ruby developer with a choice about who asks for the next one. If you want finer control, the Anthropic Ruby SDK lets you test and advance with `#next_page?` and `#next_page`:

```ruby
anthropic = Anthropic::Client.new
page = anthropic.messages.batches.list(limit: 20)
page = page.next_page if page.next_page?
```

If you would rather have the library fetch more pages as needed while your block runs over the items, call `page.auto_paging_each`.